To hand the leaderboard over from one group of players to the next, an Agent Battle host works through a short sequence in `/admin`. Saving the finished cohort's results is optional and comes first, using Download backup. The board is then cleared and the scoring window opened again for the incoming group. Test entries or junk rows left over before the event are wiped the same way. In both cases, the clearing step in Anthropic's Minecraft workshop is the Reset board button.